**Okay, I got my compaction summary back from the Claude API. Do I append it to the end of my message list and keep going?**

Don't append it; replace the list. With server-side compaction (beta header `compact-2026-09-04`), everything in the history gives way to two messages: an assistant message that holds the compaction block, followed by the next user message for Claude.

In Python, where `summary` is the response to your summary request and its `stop_reason` was `"compaction"`:

```python
history = [
    {"role": "assistant", "content": summary.content},  # the block, as it came
    {"role": "user", "content": "Keep going with the task."},
]
```

Pass `summary.content` through unchanged, because the API rejects a modified block. Keep sending the beta header on each request that follows, since they all carry the block.